**Printing the answer instead of the whole structure**

A command-line tool for home brewers asks Claude about an uploaded water-quality report. The developer prints `response.content` directly and sees a list on screen, not a readable paragraph.

That list is the normal shape of the reply. When a Messages API request references a document stored with the Claude Platform Files API, the response's `content` is a list of content blocks, each with a `type`. Python code walks the list and prints the `text` of the blocks whose type is `"text"`:

```python
response = client.messages.create(
    model="claude-opus-5-6",
    max_tokens=16000,
    messages=[{
        "role": "user",
        "content": [
            {"type": "text", "text": "Is this water hard or soft?"},
            {"type": "document",
             "source": {"type": "file", "file_id": uploaded.id}}
        ]
    }],
)
for block in response.content:
    if block.type == "text":
        print(block.text)
```

In this code, `uploaded.id` is the file ID returned by `client.files.upload()`. The `if` check limits the output to text blocks.